Three candidate prompts are on the table at a warehouse-robotics firm, and the team is choosing among them by reading a few sample reviews and voting. The prompts drive a Claude Sonnet 5 code reviewer, and the firm already owns several hundred past changes with known bugs labeled.

Those labeled cases are the better judge. When tuning code-review prompts for Claude Sonnet 5, iterate against a subset of your evals or test cases and confirm that recall or F1 score actually improves. Recall is the fraction of real bugs that the reviewer reports, and F1 combines recall with precision, the fraction of reports that are real. Measurement matters because the two can move in opposite directions: on Claude Sonnet 5, a harness tuned for an earlier model typically gains precision while measured recall can fall. The team picks a subset, runs each prompt on it, compares scores, revises and repeats.